A shop owner must decide today whether a job is worth an estimator's time, yet the customer hasn't answered a question about quantity. He wants a view now, and an updated one when the answer comes.

Under the customer-inquiry-intake skill in the Claude for Manufacturing plugin, Claude recommends bid or no-bid provisionally and never waits for the customer's answers. The recommendation names which unanswered question would change it, so the owner can see what it hangs on. It remains a recommendation: the skill never asserts a no-bid as a decision, and its rule reads "Never decide. Recommend".

When the customer's reply arrives, it re-enters at the extraction step, where fields are pulled into the intake form, and not at scoring. Claude then re-scores the inquiry and says what moved.